**I assumed moderators on anthropics/claude-code-action could only hide rude comments and had no say over actual code. Is that so?**

No, their authority reaches well beyond comments. The Code of Conduct of Anthropic's claude-code-action repository gives community leaders the right and responsibility to remove, edit or reject comments, commits, code, wiki edits, issues and other contributions that are not aligned with it. Those leaders are also responsible for clarifying and enforcing the standards of acceptable behavior, and they will take appropriate and fair corrective action against behavior that they deem inappropriate, threatening, offensive or harmful. They will communicate the reasons for moderation decisions when appropriate.